Claude Code used with API keys from a Commercial organization is within the scope of legacy zero data retention (Legacy ZDR). A Commercial organization is one under Anthropic's Commercial Terms of Service, as opposed to a consumer Claude account. One setting narrows the coverage: with metrics logging enabled in Claude Code, productivity data such as usage statistics is exempt from Legacy ZDR and may be retained. Claude Code on Claude Enterprise is not part of this arrangement and has a separate ZDR offering.